**Where to begin reading about the Zoom Windows Meeting SDK**

A developer who wants to add a particular Zoom Windows Meeting SDK feature and a developer who wants to understand how the SDK is structured are both sent to the same file first. In the zoom-meeting-sdk-windows skill, from the partner-built Zoom plugin in Anthropic's knowledge-work-plugins GitHub repository, that file is `concepts/sdk-architecture-pattern.md`. Titled SDK Architecture Pattern, it is ranked by the skill as its master document, ahead of every other guide in importance.